Residents renewing parking permits through a city's Python chatbot on `claude-sonnet-5` sometimes see the chat stop. The log shows the API declining to handle that request within the stored conversation, and the developer would rather the bot simply answer.

The error is `thread_unsupported_request`, from message threads (beta, header `message-threads-2026-08-12`), the feature that stores a conversation server-side so that later turns carry only new messages. The SDK thread helper's default is to let this error through to application code. To change that, create the helper with `unsupported_request_behavior` set to `continue_unthreaded`. After a `thread_unsupported_request` error, the helper then carries on without the `thread` parameter.

The bot still needs a handler for `thread_fingerprint_mismatch`, which also reaches application code. On the Claude API, one cause of that 400 error is a continue request that adds or drops `fallbacks`.